Suppose a company's staff reach Claude through a third-party customer support tool, and the tool's vendor asks the company to apply for zero data retention or the beta Enterprise Frontier Safeguards program. The application goes to Anthropic, it concerns the requests sent through the vendor's product, and it starts from a link that the vendor hands over. This path is known as applying from a vendor's link. The deciding condition is the vendor's request: where no vendor has asked, the right choice is the regular application for Enterprise Frontier Safeguards.